`/v1/organizations/workspaces` is the REST path for the workspaces of an Anthropic organization in the Claude Admin API. The SDK accessor for it, `client.beta.organization.workspaces` in Python, has five methods: `create`, `retrieve`, `list`, `update` and `archive`. The `ant` CLI commands for workspaces number four, `ant beta:organization:workspaces create|list|update|archive`, with `retrieve` appearing only in the SDK set. An Admin API key in `ANTHROPIC_API_KEY` is read automatically by the default SDK client and by the CLI.